**Taking away someone's channel setup rights in Claude Tag**

When a person should stop configuring Claude for a Slack channel, Claude Tag can revoke that delegation without changing their access level or the other custom roles they hold. What they lose is the set of manager cards on that channel's Configure page. To revoke it, open the channel's page, look for the check-marked names at the top of the manager list, and select the directly added person or the added group. That list opens from **Add managers**, the same control used to appoint channel managers.